Writing less comes before writing faster when long visible output is what makes a Claude API application slow. Start by specifying an output shape, using structured outputs and removing commentary between tool calls. After that, two routes lead to quicker output, and each has a price: one replaces the model, and the other costs more. The route that costs more is fast mode, and the one that swaps the model is model selection.